When an integration needs to read, change or remove one specific call list through the Zoom Auto Dialer API, the HTTP method selects the action while the path stays the same. Reading uses GET, operation ID `GetCallListbyID`. Changing uses PATCH, operation ID `UpdateCallList`. Removing uses DELETE, operation ID `DeleteCallList`. In the Zoom plugin's endpoint inventory for Claude, that shared path is `/dialer/call-lists/{callListId}`.